**Manual controls with an attestation in effect**

When someone has attested to a security control that only a person can check, and that attestation is still in effect, the Claude Compliance API reports which choice was recorded. In the security posture response (`GET /v1/compliance/organizations/{organization_id}/security_posture`), a control attested as Accepted risk has the `status` `attested_accepted_risk`, while one attested as Completed has the `status` `attested_completed`. An attestable manual control lacking an attestation in effect gets `not_attested` instead.